**Could an agent's sandbox get admin rights through mock sign-in?**

*I assumed the sandbox containers were cut off from everything else in my self-hosted Claude Managed Agents Compose stack. A colleague says the mock sign-in provider changes that. I'm on Docker Desktop.*

Your colleague is right. The release's mock sign-in provider, which lets you try the console's single sign-on, gives an administrator's token to anyone who reaches it. On Docker Desktop, "anyone" includes the sandbox containers that run your agents' tools. There is a second exposure to check: under some Docker Engine releases before 28.3.3, machines on your network can reach the provider as well. For both reasons, put nothing but throwaway data in a stack that runs the mock provider.